The state-migration exception in REVIEW.md of the Anthropic Terraform provider lets a breaking change pass review when the same pull request migrates existing state, but its scope is narrow. It covers the migrated resource type or attribute and the configuration edit that goes with it, and nothing else in the pull request. Narrowed validation, a forced replacement and a different request at apply all stay blocking. REVIEW.md's reason is that no migration helps with any of those three kinds of change.